`rfq_issued_at` is the first date on which the buyer reports having sent a supplier email for a request for quote (RFQ), as defined in the supplier-quote-request skill of the Claude for Manufacturing plugin. That date closes Chain 5's handoff segment. The skill records an email as sent only when the buyer says so, for example "sent to Example Plating and Example Finishing this morning", and it keeps both the date the buyer gave and the buyer's own words.